A cloud administrator has two Linux servers on which engineers can't pick up earlier conversations, and he suspects the provider settings on both.

For a Linux or macOS SSH host, Claude Desktop's `main.log`, in the device's logs directory, gives the result as the last word of the newest line containing `[SSH] Whether conversations on <host> may be resumed here:`. Before Claude Desktop 18.19841.0, the line contains `[SSH] Whether Claude Code on <host> goes to Amazon Bedrock and is held to it:`.

His first server ends in `other_provider`, meaning that Claude Code on the host, started through the launcher if there is one, names a provider other than Amazon Bedrock. The second ends in `wider_list_in_force`, meaning that the `allowedProviders` list in the host's managed settings holds more than `bedrock` and `mantle`.